**Q: The green in my Claude Code mod's cell grid is slightly off. I passed `0x2e7d32` and what I see looks like `#337733`. Did I pack the colors wrong?**

Your packing is fine, because that is the expected result. A `Raster`, the element that draws a grid of colored character cells in the terminal, rounds each color to a smaller palette. Exact colors are therefore not preserved, and `0x2e7d32` draws as `#337733`. The rounding applies to each color in the grid, so expect other values to shift too. For a heat map, sparkline, or game board, look at the result in a terminal and confirm that the shades you chose are still easy to tell apart after rounding.